**Q: We run Claude Fable 5.2 through Claude Platform on AWS. It's AWS, so the Bedrock exception for the older computer use tool should cover us, shouldn't it?**

It doesn't. The exception applies to Amazon Bedrock alone. Claude Fable 5.2 and Claude Mythos 5.2 reject `computer_20251124` everywhere except Amazon Bedrock, so Claude Platform on AWS rejects it for Claude Fable 5.2. Going back to `computer_20250124` won't help, because both models reject that version everywhere, Bedrock included.

What you need is the computer toolset, the current request shape for computer use. Both models take it wherever computer use is offered, and for Claude Fable 5.2 that includes Claude Platform on AWS:

```json
{"type": "computer_toolset_20260801"}
```

Leave out `name` and the display dimensions; the toolset needs no beta header.